**Looking for MCP OAuth validation on a vault**

A developer searching `client.beta.vaults` for an MCP OAuth validation call in Claude Managed Agents (beta) is looking one level too high. The vault's own methods cover creating, retrieving, updating, listing, deleting and archiving vaults. Validation is an operation on credentials, the resource nested beneath vaults. Python and TypeScript therefore call it as `client.beta.vaults.credentials.mcp_oauth_validate`, and Go names the same method `McpOauthValidate` on `Vaults.Credentials`.